A freelance cloud engineer inherits a project in which Anthropic already reaches the client's private MCP servers through a connection that Terraform does not track. He wants to bring it under Terraform without creating a second one.

The connection is an MCP tunnel, which the Anthropic Terraform provider manages as `anthropic_beta_tunnel`. This resource supports import, and an existing tunnel is identified by its tunnel ID, the unique identifier prefixed with `tnl_`. With a resource named `example_beta_tunnel`, the `terraform import` command looks like this:

```shell
terraform import anthropic_beta_tunnel.example_beta_tunnel '<tunnel_id>'
```

He replaces `<tunnel_id>` with the ID of the existing tunnel and `example_beta_tunnel` with his own resource name. As with any tunnel management, he needs a workload identity federation token with the scope `workspace:manage_tunnels` or `org:admin`, since the API refuses API keys and `ant auth login` logins.